# Worked example: an export bug handled with Claude Tag

An engineering team has Claude Tag (Claude in the channel as @Claude) and has connected its repository, `reports-app`. A report arrives that an export is coming out wrong.

**Cause first.** Maya wants to understand the problem before any code moves, so she limits the request:

> @Claude look at this in `reports-app` and tell us the cause only.

Asked for a diagnosis alone, Claude posts what it found in the thread. It leaves the code unchanged and opens no pull request.

**Then the fix.** After reading the findings, Maya asks Claude to fix the bug and to stop once a draft pull request is open and CI passes. The team had earlier taught Claude this repository's conventions, covering where files go and what a pull request must include. Claude can follow those each time it works in the repository, so Maya does not restate them.

**A correction.** Leo, who owns the export code, prefers a different approach and says so in a thread reply. He did not start the request and does not tag Claude. Neither matters, because anyone in the thread can ask for a change with a plain reply. Claude updates the pull request that is already open.

**Before the merge.** Leo reads the changed code in the pull request. He also compares the new test with the original report to confirm that it covers the reported case. Both checks should happen before anyone merges a fix from Claude Tag.